An office manager named Devraj has to book rooms for four colleagues attending a trade fair. He needs to know which hotels are in the area, what they cost, whether rooms are free, and what is within reach of each one. He would rather not piece that together from separate searches.

The Tripadvisor plugin for Claude covers each of those items. According to its marketplace listing, it has functions to search for hotels in an area and to retrieve hotel details, photos, reviews, review ratings, availability, pricing, and nearby points of interest. Devraj can begin with an area search near the fair, then ask for pricing and availability on the candidates, and check photos, reviews and nearby points of interest before choosing. All of it comes from the Tripadvisor hotels data that the plugin queries.